Stack deletion is how a customer ends Anthropic's access to an Enterprise Frontier Safeguards (EFS) bucket created by the CloudFormation template; read the "Stop using your bucket" guidance first. Removing the stack does not clear out the storage. The S3 bucket, the bucket policy, the lifecycle rules and the KMS key all remain in the account, and retained data is kept until the customer deletes it.